**Quick look at a running batch, no script handy**

*On call, inherited a Claude Message Batch mid-run. How do I see where it stands?*

The route with no code is the Console page at https://platform.claude.com/workspaces/default/messages/batches, where you can monitor the state of the batch.

The other route is the retrieval endpoint of the Message Batches API, `messages/batches/retrieve`, called with the batch's `id`. In the Python SDK:

```python
import anthropic

client = anthropic.Anthropic()
message_batch = client.messages.batches.retrieve("msgbatch_01HkcTjaV5uDC8jWR4ZsDV8d")
print(message_batch)
```

Two parts of the returned batch matter here. `processing_status` gives the stage, starting at `in_progress` and becoming `ended` when all requests have finished. `request_counts` is an object that counts the requests still processing along with the requests of each result type: `succeeded`, `errored`, `canceled` and `expired`.